**New tool calls stop, open work carries on**

At the spend cap, some Claude Managed Agents (beta) sessions refuse to start further tool calls while their list-priced total keeps climbing. The platform normally tests consumed cost ahead of each model request, but these sessions get an extra test ahead of each tool call. The test blocks only new calls; open work, even a call allowed at the cap, may go on adding cost until it finishes. This behavior applies to sessions with async tools.